The remote host's `WorktreeRemove` hook, which can delete a folder that the `WorktreeCreate` hook made for a Claude Desktop SSH remote session, isn't run by automatic deletion. It does run when a user deletes such a session in Claude Desktop 19.28495.1 or later, unless the folder is a Git worktree with uncommitted changes. It can also run for an archived session through **Delete folder**, in 19.39161.0 or later on installs without the Enterprise Admin Console.